Priya runs marketing for a small online furniture shop. Her numbers are spread across paid search, Instagram ads, her web analytics and her store's back office, and she wants to ask Claude about all of them in one place.

The Claude marketplace lists a plugin for this kind of work: Supermetrics Ads & Marketing Analytics. According to its listing, it covers advertising analytics, marketing reporting, PPC (pay-per-click advertising), paid social, SEO and organic social. The data sources it names are Google Ads, Meta Ads (Facebook, Instagram), GA4, TikTok Ads, LinkedIn Ads, Search Console, Shopify, HubSpot and "150+ more."

For Priya, the named sources Google Ads, Meta Ads, GA4 and Shopify match her four tools. The plugin's marketplace page has an "Add to Claude" button for adding it.